An HR operations lead wants an AI tool to summarize employee survey responses and asks in-house counsel whether an AI impact assessment is the only review needed. Counsel runs the use-case-triage skill from the ai-governance-legal plugin in Anthropic's claude-for-legal repository. Step 5 of the skill, cross-plugin handoffs, tells Claude to raise a privacy handoff whenever a use case involves personal data, whether employee, customer or behavioral data. The flag says a PIA, the privacy review, is likely required on top of the AI impact assessment. It then points to the privacy plugin's command, if that plugin is installed, so the PIA can run in parallel:

```
/privacy-legal:pia-generation [use case]
```

The skill's wording is "likely required", and the plugin's output remains a draft for attorney review.